Ask a contract-review agent in Claude Managed Agents (beta) which of 300 contracts have a change-of-control clause, and it may start a workflow run, a server-executed program that puts many agents to work. The answer, "41 of the 300 contracts have one," comes last, and `session.status_idle` arrives with `end_turn`. Just before the answer, `workflow_run.status_ended` reports `result: {"type": "completed"}`. Earlier still, phase events mark each phase, and every new thread sends `session.thread_created` carrying the run's `workflow_run_id`. The whole sequence begins with `workflow_run.created` and then `workflow_run.status_running`.